**Once I plug in bunyan, is `logLevel` ignored?**

*My understanding is that passing my own logger to the Anthropic TypeScript SDK hands all filtering over to that logger, so I was going to delete the client's `logLevel` setting.*

That understanding is wrong, because two filters run one after the other. The client's `logLevel` option decides which messages the SDK sends to your logger in the first place. Your logger then applies its own level and can hide more of them.

The SDK's default level is `'warn'`, which covers warnings and errors. With that default in force, debug and info messages never reach bunyan, however verbose bunyan is set to be. The reverse also holds: `logLevel: "debug"` sends everything, yet a stricter level on the logger still suppresses some of it. A message appears only when both levels let it through.